During a weekend coding club, a student called Mei reorganizes some tangled code in the Customer Support Agent project of the anthropics/claude-quickstarts GitHub repository. Nothing was broken and nothing new was added, so she is unsure how to label her contribution.

She finds her category in the Type of Change section of the repository's pull request template, `.github/pull_request_template.md`. Five checkboxes are offered there:

```markdown
## Type of Change
- [ ] Bug fix
- [ ] New feature
- [ ] Documentation update
- [ ] Code refactoring
- [ ] Other (please describe):
```

Code refactoring fits Mei's work, because she restructured existing code. Had her change been neither a bug fix, a new feature, a documentation update nor a refactoring, she would tick Other, the one option that asks the contributor to add a description.